A slow database query behind a tool is a risk when Claude calls that tool from code, because the waiting script allows only about 4 minutes per result. Reply the moment the output is ready instead of holding it, and if the tool tends to run long, think about a faster implementation. Do not read `expires_at` on the paused response as extra time, since the call times out before it. These habits guard against container expiration in programmatic tool calling on the Claude API (code execution tool `code_execution_20260120` or later).